**A planning conversation about a research team of agents**

*Two engineers are sketching a multiagent system on Claude Managed Agents, which is in beta on Amazon Bedrock.*

**Ines:** One agent plans, and others do the reading. I wrote down `multiagent_20261001` plus an advisor.

**Tomas:** Neither is available on Amazon Bedrock. The only multiagent type is `coordinator`. Keep in mind that in a coordinator's session, subagents run as the session's IAM role, not their own agent's.

**Ines:** Fine. The readers use web search and web fetch, and I'll turn both off for the planner.

**Tomas:** Bedrock has neither tool. Don't list them in the agent toolset's `configs` at all, because even an entry that disables one gets a 400 error. For search, look at AWS's Web Search Tool, which comes as an MCP tool through AgentCore Gateway.

**Ines:** Then I upload our papers through the Files API and attach a prebuilt skill for the report.

**Tomas:** There's no Files API, no Skills API, and no prebuilt skills. A skill is a folder in the sandbox where the tools run, or in Amazon S3 if we use AgentCore Runtime. Papers work in a similar way: a new session names files and folders in the sandbox or, with AgentCore Runtime, in Amazon S3 buckets.

**Ines:** What about attaching our GitHub repository as a resource?

**Tomas:** GitHub repository resources are on the unavailable list, together with credential vaults, Dreams, dynamic workflows, fast mode, session outcomes and webhook notifications.

**Ines:** So the design is a coordinator, a gateway for search, and S3 folders on AgentCore Runtime.